A car-rental company calls Claude through Amazon Bedrock and is adding an agent that reconciles fleet spreadsheets by running scripts. The developer has been hunting for the step where Anthropic hands over a container for those scripts to run in.

The arrangement on this platform is different. When Claude Managed Agents (beta) is used through Amazon Bedrock, AWS operates the service. The agent's built-in tools run in one of two places: your own AWS account or your own machine. The setup instructions are in AWS's documentation, so that is the material to follow.

The developer's decision is therefore whether the reconciliation scripts execute in the company's AWS account or on a machine it owns. Claude Platform on AWS, despite the similar name, is a separate route on which Anthropic operates the service.